**`/drives` endpoints in the Google Drive API v3**

The `/drives` endpoints manage shared drives. The google-drive-api skill in Anthropic's claude-tag-plugins repository lists them:

- `GET /drives` lists shared drives the user is a member of, with params `pageSize`, `pageToken`, `q` and `useDomainAdminAccess`.
- `POST /drives` creates one from `{"name": "..."}` and requires a client-generated `requestId` query param for idempotency.
- `GET`, `PATCH` and `DELETE` on `/drives/{driveId}` read, rename or restrict, and delete a drive.
- `POST /drives/{driveId}/hide` and `/unhide` hide or unhide it from the user's default view.